Being limited to one organization is different from knowing who is calling. A Claude Enterprise MCP tunnel has the first property, since no organization other than its creator is served, but it lacks the second, because callers are not authenticated by the tunnel. The gap is closed on each Model Context Protocol (MCP) server by requiring OAuth. A private authorization server is no obstacle, as the tunnel can be set up to carry OAuth sign-in too.